Code that rebuilds conversation history between Claude Messages API requests, for example by tidying or reformatting assistant content, must leave advisor output alone. The advisor tool (beta header `advisor-tool-2026-03-01`) returns an advisor model's plan to the executor model that is doing the task. Readable or not, that plan is resent verbatim. When it is encrypted, decryption happens on the server for the executor's benefit, and the application does none of it. The block to preserve exactly as received is `advisor_tool_result`.